Past-period results for a proposed allocation make no claim about its future behavior, and an advisor reading them is to be told so directly. That caveat travels with the numbers: they are placed in the drift analysis's Before / After section beside the allocation comparison, and any citation of them in the rationale memo (Step 5) repeats the warning. The figures in question come from the current-against-proposed comparison, Step 4b of portfolio-rebalance-review in the Claude for Financial Advisors plugin.